**How to stress-test a new model: three methods used on Claude Opus 4.6**

Anthropic's February 9, 2026 article reported that teams with early access to Claude Opus 4.6 shared one instinct, which was to throw their hardest problems at the model first. Three of their tests can be repeated as methods.

**1. Retry a bug that the previous model could not fix.** A bolt.new developer had a waterfall graph bug that had survived five-plus attempts with the previous model. Claude Opus 4.6 diagnosed it on the first try. It found eight parallel HubSpot API searches firing simultaneously, along with additional queries that used raw fetch instead of the project's rate-limited wrapper and so bypassed rate-limit protection.

**2. Hand over a large job that has existing tests.** Ben Lafferty, a Staff Engineer on Shopify's Assistants team, assigned Claude Opus 4.6 a TypeScript-to-Ruby port of a large library for an internal prototype. "It created a shim to run against the existing test cases in the repo, then ported over almost the entire spec in one shot while validating against the original test set," he said.

**3. Return to a project where earlier models stalled.** Alexandre Pesant, engineering lead at Lovable, used a side project involving complicated subway mapping and itinerary logic, where he had hit a wall with previous models. He ran Claude Opus 4.6 at max effort and said, "It went further than others." Pesant also noticed a difference in autonomy, which he tied to the model's ability to use the browser and test on its own inside Lovable.